Dana runs a two-person landscaping firm and wants to see what a cash forecast from Claude looks like before she connects her own accounts. Anthropic's Small Business plugin (`small-business`, in the GitHub repository `anthropics/knowledge-work-plugins`) has a skill called cash-flow-snapshot, and that skill includes a worked example at `small-business/skills/cash-flow-snapshot/reference/examples/worked-example.md`.

The example describes a small services business with QuickBooks and PayPal connected, three active customers, monthly payroll and office rent. It starts from the input data and ends with a chat summary and a spreadsheet. The customers (Acme Corp, BlueSky LLC and Crestwood Inc), their invoices and all the dollar amounts are sample data. Dana can use the example to learn the shape of the output, but its figures say nothing about her own business.